A freelance accountant wants to know exactly what functions Claude gets before she links it to her Bajaj Finance account to look up her loans and card.

The Bajaj Finance connector for Claude provides 11 tools, which are the operations it makes available:

- `customer_details`
- `customer_relations`
- `emi_card_details`
- `loan_dues`
- `loan_flexi`
- `loan_summary`
- `product_constraints`
- `product_faq`
- `product_info`
- `product_master_list`
- `show_emi_card`

With the connector she can view active loans and outstanding dues, check Flexi loan details, see her EMI Network Card limit, status and details, and ask about products, charges and eligibility. She puts her questions in plain language after signing in with her registered mobile number. The connector is read-only, so it retrieves information without making payments, changing the account or submitting applications.